# Worked example: decoding a one-line request with the memory-management skill

The memory-management skill in Anthropic's productivity plugin (GitHub repository anthropics/knowledge-work-plugins) aims to turn workplace shorthand into understanding. Its made-up sample request is "ask todd to do the PSR for oracle", a sentence that the skill says has no meaning without memory. The steps below follow the lookup order the skill gives Claude.

**Step 1: check the hot cache.** `CLAUDE.md` is the short working-memory file, and it is consulted first. In the example, it resolves "todd" to Todd Martinez of Finance and "PSR" to Pipeline Status Report. It has no entry for "oracle".

**Step 2: search the glossary.** A term missing from `CLAUDE.md` is looked up in `memory/glossary.md`, which the skill calls the complete "decoder ring" for every person and term. This file is allowed to grow indefinitely. Here it shows that "oracle" means the Oracle Systems deal, worth $2.3M, and not the company.

**Step 3: ask, if both fail.** Had the glossary also lacked the term, the skill's last step is a question to the user: "What does X mean? I'll remember it."

**After decoding.** Knowing who and what a request refers to may not be enough to carry it out. The folders `memory/people/`, `memory/projects/` and `memory/context/` keep rich detail for execution, such as full profiles, history and context. The sample profile for Todd Martinez, for instance, records that he prefers Slack direct messages, is very direct, and is best reached in the mornings.